A restaurant group's menu-costing agent logs the moment its script requests an ingredient price and the moment the lookup begins. The gaps are uneven, and the developer starts drafting retry code.

In Claude Managed Agents with async tools (beta, header `managed-agents-2026-04-01`), a call made from a script isn't promised an immediate start. The server can hold it while other calls run or wait on you. It can also hold it while the agent responds, lists the thread's scripts, or ends one of them.

Rate limits produce a wider pause. When your organization's sessions reach one, the server retries the script's call later, and the thread does nothing else until then. The server already handles that retry, so treat the gaps as possible delays and avoid logic that depends on a call starting at once.